Colleagues can get into a Claude Team or Enterprise organization without anyone sending them an invite. While signing up, a person with a matching email domain is able to find the organization and ask to join it, provided discoverability has been turned on. Whether that person is admitted automatically or only after approval is configurable. The feature that makes this self-service joining possible is called organization discovery.